**Q: Which components ship with the Vouch plugin? Names, please.**

The Claude marketplace listing for Vouch shows ten components in two groups. The first group has seven: vouch-init, vouch-promote, vouch-resume, vouch-run, vouch-status, vouch-verify and vouch-witness. The second group has three: vouch-adversary, vouch-judge and vouch-stage. The groups are connected, since vouch-run, from the first group, spawns the vouch-stage subagent to do each stage's work and can optionally call vouch-adversary to check claims. Every component name starts with the prefix "vouch-".